A screenwriting feedback tool is deployed twice, each copy reaching Claude Fable 5.2 (`claude-fable-5-2`) through a different provider. Its Ruby maintainer wants declined requests handed to a second model in both deployments and hopes to avoid writing retry logic.

The Anthropic Ruby SDK covers both cases, and the choice depends on the provider. Where server-side fallback is supported, the beta messages call carries the `fallbacks` parameter, for example `fallbacks: [{model: "claude-opus-4-8"}]`, along with the beta header `server-side-fallback-2026-07-01`. Where it is not supported, the SDK does the retry itself through `Anthropic::BetaRefusalFallbackMiddleware`, which is passed as `middleware:` at client creation with that provider's model ID. In the middleware deployment, `fallbacks` is left out of the request, and each `client.beta.messages` call receives the conversation's `Anthropic::BetaFallbackState` through `request_options: {fallback_state: state}`.